Storefront code for a Subbly shop can load the hosted cart widget, named `SubblyCart.js`, and can put products, plans, variants, bundles and surveys into the cart with `useSubblyCart`. A developer who wants an AI assistant's help writing this cart and checkout code can get it from the Subbly Ecommerce Toolkit plugin in the Claude marketplace. The component responsible for that work is called `subbly-cart-and-checkout`.